Hoping for full access to Go's infrastructure, the developer of a chess-engine benchmark adds `goproxy.io`, `go.dev` and `proxy.golang.org` to the sandbox's allowlist. Some requests to them still do not go through.

Claude Managed Agents (beta) treats these hosts specially. In a cloud environment with `limited` networking, Go's module services and sites accept just some `GET` and `HEAD` requests, and naming them in `allowed_hosts` does not lift that restriction.

Ordinary builds are largely covered anyway. The module proxy `proxy.golang.org` and the checksum service `sum.golang.org`, both opened by setting `allow_package_managers` to `true`, fully serve most modules from well-known public hosts like `github.com`, `golang.org` and `k8s.io`. Which module hosts count as well known is decided by a list that Anthropic maintains, and entries in `allowed_hosts` have no effect on it. Modules from other hosts get only partial service.